**Why MCP removed sessions instead of making them optional**

SEP-2567, "Sessionless MCP via Explicit State Handles", is a Model Context Protocol (MCP) proposal created on 2026-03-11. Its status is Final, so it is kept as a record of the accepted design, and the current specification holds the authoritative requirements. The proposal removes the protocol-level session and leaves cross-call state to explicit handles, which are server-minted identifiers such as `basket_id` that the model passes into later tool calls.

A companion proposal, SEP-2575, already lets MCP run behind load balancers without sticky routing, because it removes the `initialize` handshake. Sessions could therefore have survived as an opt-in capability. SEP-2567 rejects that compromise for three reasons.

The first concerns caching. A client can reuse a `tools/list` result across session boundaries only if it knows that the server does not mutate the list per session, and it has no way to know that in advance. It must fetch again for each session and each server, even though few servers would opt in. The `O(subagents × servers)` cost arises because sessions are possible, whether or not anyone uses them.

The second reason is the pull that a primitive exerts on design. When the spec offers session-scoped state, server authors reach for it in workflows that explicit IDs would serve better.

The third is implementation surface. SDK authors have to implement each protocol concept, it has to be documented, and new users have to learn it.

Removal costs no expressive power, according to the proposal. One connection gets exactly one session scope, whereas the model can create as many explicit IDs as it needs and share or isolate each one separately. A single ID created at the start of a conversation reproduces anything that a session could express, while a session cannot reproduce everything that IDs can.